**I'm new to administering Claude Enterprise. We already have dashboards and get a bill every month, so what would I actually do with cost data from an API?**

According to Anthropic, the token usage and USD cost data in the Claude Enterprise Analytics API lets an organization track spend beyond three existing routes: dashboards, CSV exports and the monthly bill. Anthropic names three places the data can be sent. One is chargeback, meaning the allocation of costs internally to those who incurred them. Another is the organization's own business intelligence (BI) tools. The third is invoice reconciliation, meaning checking the figures against what was billed. The endpoints that return this data were announced on May 7, 2026, in public beta for Claude Enterprise organizations on consumption plans.